StudyFetch, a Claude-powered learning platform, had some students who maintained study streaks of over 240 days. Anthropic's case study attributes this engagement to the company's implementation of spaced repetition and interactive learning. CEO and co-founder Esan Durrani said, "Our goal isn't just engagement, it's actual learning," and added that students spend hours on the platform because they are mastering the material.